Subtitle files at a film-festival service pass through an automated review, and staff ask for a status line that explains what the reviewer is thinking during the wait. The developer parses incoming events for text and finds none.

With outcomes in Claude Managed Agents (beta), the reviewer is a grader that scores the agent's work against a rubric. While it runs, the stream delivers heartbeats:

```json
{
  "type": "span.outcome_evaluation_ongoing",
  "id": "sevt_01ghi...",
  "outcome_id": "outc_01a...",
  "iteration": 0,
  "processed_at": "2026-03-25T14:02:10Z"
}
```

A heartbeat shows only that the grader is working, because its internal reasoning is opaque. The status line can honestly say "review in progress" and show the latest `processed_at` time. Readable feedback comes afterward, in the `explanation` field of the `span.outcome_evaluation_end` event.